Session mode lets a self-hosted Claude Managed Agents deployment keep PgBouncer while leaving transaction mode ahead of the 0.20.0 upgrade. Switching takes two steps. First, set `pool_mode` to `session` in `pgbouncer.ini` or in your provider's settings, and do the same in any override for your database or user. Second, reconnect the servers. The second step matters when PgBouncer changes mode without restarting: some API requests fail, and unless the servers are restarted, sessions can stop answering for several minutes.